Too little guidance, unclear or inefficient wording, and excess explanation are three problems to look for when trying an Agent Skill on different models, and each pairs with a model family. Sufficiency of guidance is the thing to verify on the fast, economical family, Claude Haiku. Clarity and efficiency are the focus on the balanced family, Claude Sonnet. Over-explaining is what to watch for on the family characterized by powerful reasoning, Claude Opus.